Intelligence, speed and cost are the three qualities that Anthropic's AI models balance against each other, and each model in the lineup strikes that balance in its own way. On July 24, 2026, Anthropic named four members of the lineup in an article on choosing a model: Fable, Opus, Sonnet and Haiku. Together they make up what the company calls the Claude model family.